# How to set up a weekly digest routine in Claude Tag

A routine in Claude Tag is work that Claude repeats on a schedule. These steps create one that posts a weekly status digest in your team's channel.

**1. Add Claude Tag to the channel.** It joins as @Claude. Connect the team's tracker as well, since the digest draws on tickets.

**2. Decide three things.** The setup message sets the day the digest is posted, the time zone, and the sections your team wants to see. Agree on them before you write.

**3. Send the setup message once.** Post it in the team's channel. The wording is your own; for example:

> @Claude, every Friday afternoon, Pacific time, post a status digest here. Use three sections: decisions made, still open, and next week.

You do not repeat this request. Each week from then on, Claude posts a digest built from the channel's threads and from the tickets and pull requests linked in those threads.

**4. Check the schedule.** Ask Claude to list the channel's routines:

> @Claude, which routines are set up in this channel?

Claude answers with the channel's routines and gives the day and time it scheduled for each one. Read the time shown for the digest and compare it with what you asked for. This check is how you confirm that the time zone is the one your team meant.